**I noticed a "Verified" label on the Tableau plugin for Claude. I take that to mean Anthropic confirmed who the developer is. Do I have that right?**

Yes, that is what the label means. In the Claude marketplace, "Verified" is a developer tier, and the Tableau plugin is listed in that tier. The marketplace explains the tier in these words: "Verified plugins come from developers whose identity Anthropic has verified."

The developer in this case is Tableau, which is credited as the maker of the plugin. As worded, the explanation concerns the identity of the developer, so the label tells you that Anthropic has verified who is behind the Tableau plugin.